A developer dislikes the colors in a page from Claude Sonnet 5, replies with a quick complaint about one of them, and gets new colors that then show up just as consistently as the old ones did. That trade of one fixed palette for another is what vague feedback like "make it clean and minimal" tends to produce. Reliable change comes from either spelling out a concrete alternative design or asking Claude Sonnet 5 for proposed options ahead of the build.